Fear of breaking something had kept product managers and designers at Base44 out of certain parts of the vibe-coding platform. By July 2026, Yoav Orlev, who ran product there, was encouraging them to build in those areas. His reason was trust in a model to handle complex tasks, one that he said gave the company "the confidence to make bolder moves with the business": Claude Fable 5.